**Finding out what an MCP server can do before calling it**

Before trying to use a server's tools, a Model Context Protocol (MCP) client needs to know which ones exist. It asks with a JSON-RPC 2.0 request whose method is `tools/list`. Under MCP version 2026-07-28, nothing has to be added to `params` except `_meta`, the metadata block that accompanies all MCP requests and carries items such as the protocol version and client capabilities. When a client pages through results, it adds the optional `cursor` parameter, and otherwise it can leave `cursor` out.